What did an organization actually pay per token on the Claude API over a given month? The answer is spend divided by volume, with both numbers covering the same dates and the same kind of token. The result is called the effective realized rate, and it serves as a fallback when published rates can't be fetched. In Anthropic's Usage and Cost Analytics API, the spend (in cents) comes from `GET /v1/organizations/analytics/cost`, and the matching token counts come from `GET /v1/organizations/analytics/usage`.